After months of real-world trials, Tomás believes his group's Model Context Protocol (MCP) add-on is settled. He drafts a pull request that simply drags the file into the folder for finished work and asks a colleague to approve it.

That shortcut skips the gate set by SEP-3392, the MCP Extension Lifecycle process created 2026-09-25. A Beta extension enters Stable through a second Extensions Track SEP, the first being the one that admitted it to Beta. An Extension Maintainer (a maintainer listed in the repository's `MAINTAINERS.md`) or the Working Group submits it, and it follows the same review and acceptance process as a Standards Track SEP.

Only when that SEP reaches Final does the extension move to `specification/stable/<name>`, through a pull request that links the SEP and that a Core Maintainer approves. The Extension Maintainers then publish the first Stable revision.